After a demo, a startup founder says the buttons in his team's app feel dead, and he asks the developer what small movements a polished interface should have. The developer pulls up the micro-interactions, brief animated responses to a single user action, listed in the Canopy build plan. That file, `prompts/canopy/BUILD_PLAN.md`, specifies a JIRA-like app in Anthropic's archived riv2025-long-horizon-coding-agent-demo repository. Each response has a duration:

```
- Button hover: scale 1.02, shadow increase (150ms)
- Button click: scale 0.98 (100ms)
- Card hover: lift effect, shadow increase (200ms)
- Checkbox check: checkmark draws in (200ms)
- Dropdown open: fade + slide down (150ms)
- Toast notification: slide in from top (300ms)
```

A toast is a short pop-up message. Buttons in Canopy grow slightly on hover and shrink slightly on click, and the durations run from 100ms to 300ms.